The same banner ad went through a QA engineer's moderation pipeline twice and picked up an extra flag the second time. She is about to start debugging the rule engine.

In the Python pipeline from the Claude Cookbook guide "Content policy enforcement with Claude", the engine is the wrong suspect, because it is deterministic and never calls a model. Extraction, the Claude call that reads content into typed fields, is the only nondeterministic stage. The guide's own outputs show it: one synthetic sportsbook creative got `text_coverage` `"low"` in one extraction and `"medium"` in a later one, which fired `3.1b_text_coverage_medium`.

Measuring this pipeline is therefore really an extraction eval. Production tuning effort should go to three places: the field descriptions in the schema, which double as extraction instructions, the judge instructions that define model-judged fields, and the quality of the images.